**Q: Managed Agents session went idle with `requires_action`. Now what?**

The session is waiting for an answer from you. In Claude Managed Agents, when a `session.status_idle` event has `stop_reason.type == "requires_action"`, you confirm a pending tool call by posting a `user.tool_confirmation` event to `/v1/sessions/$SESSION_ID/events`. It names the call's event id in `tool_use_id`, sets `result` to `allow` or `deny`, and has a `deny_message` field:

```
{"type":"user.tool_confirmation","tool_use_id":"<event id>","result":"allow"|"deny","deny_message":"..."}
```

Custom tools, which your client executes, use a different event. Return their output with `user.custom_tool_result`, which carries `custom_tool_use_id` and `content`:

```json
{"type":"user.custom_tool_result","custom_tool_use_id":"<id>","content":[{"type":"text","text":"..."}]}
```